**Blocked by a usage limit in Claude Code**

*Question:* My request just got blocked by my claude.ai usage limit. Is stopping for the day my only choice?

*Answer:* No. Run `/rate-limit-options` and Claude Code shows ways to keep working when a claude.ai usage limit blocks a request:

- Wait, and continue automatically when the limit resets.
- Add usage credits.
- Upgrade your plan.

The command requires a claude.ai subscription. Version matters for the first choice, because the wait-and-continue rows need Claude Code v2.1.234 or later. If those rows are missing from your menu, check which version you are running.